The 3-slide, 5-minute presentation in Skill 8 (Integration and Synthesis) of the Bio-Research plugin's scientific-problem-selection skill gives each slide a role. Slide 1, The Opportunity, holds the setting, problem statement, one key figure or schematic, and why it matters. Slide 2, Your Approach, holds the new angle, key experiments or analyses, feasibility and decision tree highlights. Slide 3, Impact and Timeline, holds what will be learned or enabled, success metrics, milestones and the researcher's advantage. The design tips are minimal text (bullets are fine), strong visuals, telling a story rather than cataloging facts, and letting passion show.